**How the NIH/FDA Protocol Template Is Organized**

The clinical-trial-protocol skill in Anthropic's anthropics/healthcare repository bundles an NIH/FDA template, `assets/FDA-Clinical-Protocol-Template.md`. The template is a suggested format for Phase 2 and 3 trials funded by the National Institutes of Health (NIH) and conducted under an FDA Investigational New Drug (IND) or Investigational Device Exemption (IDE) application. It opens with a Statement of Compliance, followed by 11 numbered sections. Section 1 is Protocol Summary, Section 9 is Statistical Considerations, Section 10 is Supporting Documentation and Operational Considerations, and Section 11 is References.

Section 1 begins with the Synopsis (1.1), a table of ten fields: Title, Study Description, Objectives, Endpoints, Study Population, Phase, Description of Sites/Facilities Enrolling Participants, Description of Study Intervention, Study Duration and Participant Duration.

Within Section 9, subsection 9.4 Statistical Analyses starts with the general approach and the analysis of the primary efficacy endpoint(s). Items 9.4.3 to 9.4.9 then address secondary endpoints, safety analyses, baseline descriptive statistics, planned interim analyses, sub-group analyses, tabulation of individual participant data and exploratory analyses.

Section 10.1, Regulatory, Ethical, and Study Oversight Considerations, has 12 subsections:

1. Informed Consent Process
2. Study Discontinuation and Closure
3. Confidentiality and Privacy
4. Future Use of Stored Specimens and Data
5. Key Roles and Study Governance
6. Safety Oversight
7. Clinical Monitoring
8. Quality Assurance and Quality Control
9. Data Handling and Record Keeping
10. Protocol Deviations
11. Publication and Data Sharing Policy
12. Conflict of Interest Policy

Section 10 finishes with 10.2 Additional Considerations, 10.3 Abbreviations and 10.4 Protocol Amendment History.